**I turned on `claude.googleapis.com` in my project. Isn't that all Claude Models on Google Cloud (Anthropic managed) needs?**

That's one of two. Each Google Cloud project that calls Claude Models on Google Cloud (Anthropic managed) needs both of these services enabled:

| Service | Purpose |
| --- | --- |
| `claude.googleapis.com` | Serves the API and defines the IAM permissions. Calls fail without it. |
| `anthropic-managed-claude.cloudpartnerservices.goog` | The Google Cloud Marketplace service that attributes the project's usage to your subscription. |

You've enabled the service that answers requests, but the Marketplace service that links usage to the subscription is still missing. Enable it on the same project. The requirement applies project by project, so having both services on in one project does nothing for another project that also makes calls.